**Decision guide: prompting for quotes or using the citations feature**

A developer who wants Claude to show where an answer came from has two options on the Claude API. One is a prompt that asks Claude to quote or name its sources. The other is the citations feature, which is enabled on document blocks and returns supporting passages in a structured form. Three considerations favor the feature.

**Cost.** If your prompt has Claude write out direct quotes, switching might save money. With citations, the quoted passage arrives in a field named `cited_text`, and that field is not counted toward output tokens.

**Reliability.** The API parses each citation into a defined response format and pulls `cited_text` out directly. As a result, citations are guaranteed to hold valid pointers to the documents you sent, which matters if your interface links each claim to a location in a file.

**Relevance.** Anthropic's evaluations compared the two approaches and found the citations feature significantly more likely than purely prompt-based methods to cite the most relevant quotes.

One limit should be checked before you commit. Citations covers text only. Claude cannot cite an image, and this includes images embedded in a PDF. If the evidence your users need lives in the pictures of a document rather than its text, the feature cannot point to it. For text in supported documents, the three advantages above apply.